A developer sees `"image_input": {"supported": true}` in a `curl` response from the Claude Models API, moves to Python, writes `m["capabilities"]`, and gets a `TypeError`. The cause is that the Anthropic Python SDK returns typed attributes for every field of the model object. The fix is to follow the JSON keys with dots, so the nested vision flag becomes `m.capabilities.image_input.supported`, guarded because `capabilities` can be `None`.

```python
m = client.models.retrieve("claude-opus-4-8")
if m.capabilities:
    print(m.capabilities.image_input.supported)
```